Noor set her retail company's own OpenTelemetry collector in the claude.ai admin console so that Claude for M365 diagnostics would land in her dashboards. Two things puzzle her: metrics still go to Anthropic, and a few stretches of traces are missing from her collector.

Both match how the add-in routes telemetry. While it has a custom collector's settings loaded, traces and logs go only to that collector, and metrics still go to Anthropic.

The gaps can come from loading. Until a collector set in the claude.ai admin console has loaded, traces and logs go to Anthropic instead. The same happens after a read of that setting fails, and it lasts until a later read succeeds. During those periods the data passes through the allowlist filter, which removes every field not on the list, so it excludes conversation text, document contents, and file names.